**Q: I asked Claude to set up a recurring job in Cowork, and it ran overnight using tools without asking me once. I thought scheduled tasks always waited for permission?**

That changed in Claude Desktop v2.19675.0 (2026-10-01). The release made scheduled tasks that Claude creates for you in Cowork use "Automatically approve" by default, where your organization allows that mode. Under it, a task's runs use tools without asking first and pause only when something looks unsafe. Two limits came with the change. The default applied only where the organization allows "Automatically approve", and it did not apply in third-party deployments where tasks run on your own computer.